**Do retirement dates only get published for old Claude models?**

*I figured the newest ones wouldn't be on any such list yet.*

They are listed too. Each Claude model has a lifecycle status and a retirement commitment, and Anthropic publishes both for every model at platform.claude.com/docs/en/about-claude/model-deprecations.

For the latest models, the commitment is a "not sooner than" date. Claude Haiku 5.5 retires not sooner than October 7, 2027, Claude Fable 5.2 not sooner than November 9, 2027, and Claude Opus 5.6 and Claude Sonnet 5.6 not sooner than December 21, 2027. A model marked retired may still be available on other cloud platforms, and the Model deprecations page is where to read more about that.